**Needs setup** is what the Claude Console displays for a customer-owned bucket in Enterprise Frontier Safeguards (beta) while **Test setup** hasn't passed. For Amazon S3, the Admin API reports the same state as a `status.type` of `pending_configuration`, meaning registered and not yet activated. After **Test setup** passes, and as long as no workspace uses the bucket, the Console label is **Ready** and the matching Amazon S3 API value is `available`.